# Briefing: How Verifiable React Separates Components, Specs and Verifiers

**Subject.** Verifiable React is a Vite + React todo app in `how-we-claude-code/phase-3-verify` of Anthropic's anthropics/cwc-workshops repository. Its architecture divides verification among three parties.

**Components publish state.** Every component writes `data-verify-*` attributes to the DOM, for example `data-verify-unit="TodoApp"` together with `data-verify-total`, `data-verify-done`, `data-verify-active` and `data-verify-filter`. This DOM contract, supported by `verifyAttrs()` and `src/verify/core/contract.ts`, is what verifiers and agents read. They do not read React internals, which keeps the surface stable across refactors provided the contract still holds.

**Specs declare expectations.** The directory `src/verify/specs/` holds one `.verify.ts` file per unit. Each file registers a VerifiableUnit for a component or feature, made up of a Zod schema for the props, invariants (predicates that must hold over the mounted DOM) and fixtures (named, reproducible render configurations, optionally with imperative `act()` steps that drive interaction).

**Verifiers inspect.** Four pluggable verifiers sit in `src/verify/verifiers/`. Each one examines a mounted unit and returns structured `Check`s.

| Verifier | What it checks |
|---|---|
| `schema` | The props match the Zod schema. |
| `invariants` | The unit's declared predicates hold. |
| `dom-contract` | The `data-verify-*` attributes are present and self-identifying. |
| `a11y` | Buttons are named, inputs are labeled, and images have alt text. |

Three of the four correspond to something declared elsewhere: `schema` and `invariants` test what the unit's spec declares, and `dom-contract` tests what the component emits.

**Consequence for extension.** Verifiers are independent of components. Adding a new kind of verification, such as a visual diff, a perf budget or i18n, takes one new file and its registration, and no component has to change.